**Orchestrator with exactly one worker type: config?**

*Claude Managed Agents, Python. Planner agent should hand tasks to my one existing worker and nothing else.*

Create the planner, called the orchestrator, with a `multiagent` block and no `tools` argument. List the worker in `predefined_agents`, and disable inline agents and workflow runs, which are on by default. Here `worker` is the agent returned by an earlier `client.beta.agents.create` call, and the system prompt is shortened.

```python
import anthropic

client = anthropic.Anthropic()
BETAS = ["managed-agents-2026-04-01"]

orchestrator = client.beta.agents.create(
    name="search-orchestrator",
    model="claude-fable-5-1",
    multiagent={
        "type": "multiagent_20261001",
        "subagents": {
            "type": "enabled",
            "inline_agents": {"type": "disabled"},
            "predefined_agents": [{"type": "agent", "id": worker.id}],
        },
        "workflows": {"type": "disabled"},
    },
    system=(
        "Break the question into focused sub-questions and "
        "delegate each to a worker via create_agent."
    ),
    betas=BETAS,
)
```

The feature is in beta, hence `betas`. The `predefined_agents` list is snapshotted when the orchestrator is created or updated, so update or recreate the orchestrator after changing the worker's definition.